After a call to `POST /v1/organizations/workspaces/{workspace_id}/members` succeeds, the Claude API answers with a record of the new membership. The caller can read the user from `user_id`, the Workspace from `workspace_id`, the member's role from `workspace_role`, and the kind of object from `type`. These four fields make up the `WorkspaceMember` object, which is the return value of Create Workspace Member.

```json
{"type": "workspace_member", "user_id": "user_01WxYzAbCdEfGhJkMnPqRsTu", "workspace_id": "wrkspc_01AbCdEfGhJkLmNpQrStUvWx", "workspace_role": "workspace_admin"}
```